The `/commercial-legal:customize` skill in Anthropic's claude-for-legal repository supplies three sample explanations of downstream effects for Claude to model. Lowering a liability cap fallback from 12 months to 6 months means `/review` will flag anything above 6 months as a deviation, while existing deal-debrief entries stay as logged. Adding a new escalation approver means redlines beyond the user's own authority route to that person, and `/escalation-flagger` includes them by default for the matching risk band. Moving risk posture from middle to aggressive means more vendor-friendly positions are accepted without flagging and the `[review]` bar shifts higher.